A Maintainer in the Model Context Protocol (MCP) project is the steward of a named area, such as an SDK, a tool, a docs area or a group. Candidates need six or more months as a Member with sustained contributions, plus leadership or ownership of something concrete. They must know the roadmap, the design principles and how the area is used in practice, and they must have completed security and governance onboarding. A Maintainer is also required to act for the project over the interests of any employer.